Two explanations belong with each code block in a Claude Cookbooks notebook, and their timing differs. The first comes ahead of the code and says what it is going to do; the second follows the run and covers what readers have just learned. The rule is from the style guide of the cookbook-audit skill in the anthropics/claude-cookbooks repository, which also lists code without context among the things to avoid.